**Keeping approvals across git worktrees**

An approval given inside one git worktree (one of several checkouts of a single repository) carries over to later Claude Code sessions and to other worktrees as of Claude Code 2.1.211. That release achieved this by changing the save location of the approval to the root of the repository. The rules affected by the change are Claude Code's "always allow" permission rules.